**Setup token for our Claude Enterprise MCP tunnel sat in a public build log overnight. What could someone have done with it?**

For as long as the setup token was unrevoked, its holder could add a certificate authority (CA) to the tunnel or revoke one. Each action has lasting effects. A CA that the holder added stays active after you revoke the token, and a CA that the holder revoked makes requests fail on any install still using it.

So an Owner revokes the token under **Setup tokens** on the tunnel's page, and the check follows. The engineer who runs the tunnel stack lists the CAs that should be there, and the Owner compares that list with **Certificates** and checks each token.